An IT administrator at a dental group receives a ticket saying only that calling "doesn't work" in the scheduling tool. Before passing it to a developer, he wants to know which details to collect.

Among the routing questions that the Zoom plugin's phone reference says to ask first, two cover his case. The Zoom plugin is a partner-built Claude plugin in the anthropics/knowledge-work-plugins repository. One question concerns account posture: whether a Zoom Phone license is assigned, whether the user is enabled, what admin permissions exist, and the site or queue scope. The other concerns the exact failure, made up of the HTTP status, the Zoom `code` and `message`, the endpoint or event name, and a sample payload. The administrator can check the account items himself and ask the ticket's author for the failure details.